**Q: I've always assumed a repo's conduct rules stop at the repo itself. So the one for anthropics/claude-code-playground wouldn't cover someone at a conference, would it?**

It can cover that person. The Code of Conduct of anthropics/claude-code-playground applies within all community spaces, and it also applies when an individual is officially representing the community in public spaces. Acting as an appointed representative at an online or offline event is one of its three examples of representing the community. The other two are using an official e-mail address and posting via an official social media account. For the conference case, the condition is that the individual is officially representing the community there.